Intended audience, HIPAA readiness and existing access programs all bear on whether a Claude Platform organization can proceed. Offering the feature to customers requires Anthropic's approval, and without it use stays internal. Having HIPAA readiness turned on excludes the organization. Certain Anthropic access programs conflict, although the Cyber Verification Program doesn't, so companies should let their account team or Anthropic support know which programs their organizations take part in. These are the three limits on the beta known as Enterprise Frontier Safeguards (EFS).